The reply mode is the Claude Tag setting for how Claude takes part in a Slack channel. It can't be cleared: a Claude Tag API request that clears a stored reply mode returns `400`. When syncing settings from version control with this API (beta, Claude Enterprise only), leave the reply mode out unless the configuration declares one.